An insurance broker runs two Python services on Amazon's cloud. One reaches Claude through Amazon Bedrock to sort incoming claims. A newer one, which writes renewal letters, will go through Claude Platform on AWS. The developer copied the install line from the first service into the second and wonders whether it is the right one.

It is not: the Anthropic Python SDK has a separate pip extra for each AWS integration. An extra is the name in square brackets after the package name.

```bash
# For Amazon Bedrock support
pip install "anthropic[bedrock]"

# For Claude Platform on AWS support
pip install "anthropic[aws]"
```

The claims sorter therefore keeps `anthropic[bedrock]`, and the renewal letter service installs `anthropic[aws]`.